Omar maintains build pipelines at a travel company and wants to know which program goes inside the Claude Gateway container and how to confirm the download is intact.

In the Claude Gateway Terraform (Cloud Run) example from the anthropics/claude-code repository, it is the public Claude Code linux-x64 release binary, which includes the `gateway` subcommand. The version comes from `/latest`, and the sha256 is checked against the release's `manifest.json`, with the file deleted on a mismatch:

```bash
BASE="https://downloads.claude.ai/claude-code-releases"
VERSION="$(curl -fsSL --proto '=https' "${BASE}/latest")"
curl -fL --proto '=https' --proto-redir '=https' -o ../claude \
  "${BASE}/${VERSION}/linux-x64/claude"
WANT="$(curl -fsSL --proto '=https' "${BASE}/${VERSION}/manifest.json" \
 | tr -d '[:space:]' | grep -oE '"linux-x64"[^}]*' | grep -oE '[a-f0-9]{64}' | head -1)"
[ "$(openssl dgst -sha256 ../claude | awk '{print $NF}')" = "${WANT}" ] \
  && echo "sha256 OK" || { echo "checksum mismatch" >&2; rm -f ../claude; }
```

The Dockerfile picks the binary up at `gcp/claude`. Omar also learns that `../setup.sh` §3 automates the same download-and-verify.